**Handover note: how our recipe-blurb importer pairs Claude's replies with recipes**

Priya, you are taking over the Java importer that reads output from the Claude Message Batches API, the service that processes our Messages API requests asynchronously in bulk. Here is what the result handler depends on.

When we submit, every recipe becomes one `BatchCreateParams.Request`, added with `.addRequest(...)`. The request has two parts: a `.customId(...)`, which we set to something like `"recipe-481"`, and a `.params(...)` with the prompt. Batch results arrive in any order, so the fifth result may belong to any recipe. Always look up the recipe by custom ID and never by position.

The handler receives one `MessageBatchIndividualResponse` at a time. It reads `response.customId()` first and then tests `response.result()` for each of four outcomes with `ifPresent`:

```java
void handle(MessageBatchIndividualResponse response) {
    String id = response.customId();
    response.result().succeeded().ifPresent(ok ->
        ok.message().content().forEach(block ->
            block.text().ifPresent(text -> System.out.println(id + ": " + text.text()))));
    response.result().errored().ifPresent(failed ->
        System.out.println(id + ": " + failed.error().error()));
    response.result().canceled().ifPresent(canceled -> System.out.println(id + ": canceled"));
    response.result().expired().ifPresent(expired -> System.out.println(id + ": expired - resubmit"));
}
```

The success branch is the deepest. `ok.message()` is Claude's reply, `content()` holds its blocks, `block.text()` is present when a block holds text, and `text.text()` is the string we print beside the ID. A reply with several text blocks therefore prints several lines under the same recipe.

Please keep all four branches (`succeeded()`, `errored()`, `canceled()` and `expired()`) if you refactor. They are how each submitted recipe ends up with a line in the log, whichever way its request finished.